**`refresh_token` and `offline_access` in MCP authorization**

`refresh_token` is the value that a Model Context Protocol (MCP) client SHOULD list in its `grant_types` metadata if it wants refresh tokens. `offline_access` is the value that an MCP server SHOULD NOT include in the `WWW-Authenticate` scope or in its Protected Resource Metadata. Both rules were added as refresh token guidance in the 2026-07-28 revision of the MCP specification (SEP-2207).